A project manager planning a messaging assistant needs to guess which part will consume the schedule: the AI model or everything around it. Adalat AI's experience with its WhatsApp court helpline points to the second. The nonprofit implemented the Claude API integration in 2 days and had the first working prototype within 1 week. CTO Arghya Bhattacharya said in Anthropic's case study: "The biggest implementation challenge wasn't actually Claude." He located it in the surrounding infrastructure: integrating with India's fragmented court data systems, handling the WhatsApp Business API, managing multilingual flows, and building the case identification layer that sits upstream of the LLM, the large language model. "Claude was the part that 'just worked,'" he said.